Teams that run HTTP hooks with the Bash sandbox turned on have a step to take for Claude Code 2.1.339 if they work behind a company proxy, or if their self-hosted runner uses the `--proxy-authorization-*` flags. In both cases the way the hooks are sent changed. The instruction is the same for each: add the host of every hook to `sandbox.network.allowedDomains`.